# Flashcards: Enterprise Admin API key scopes in Claude Enterprise

A scope is a permission held by an Enterprise Admin API key. Cover each back and answer from the front.

**Front:** Which scope works across several APIs, and can it change anything?
**Back:** `read:org_audit`. It can't make changes, as it is read-only and intended for security audits.

**Front:** Who is able to create a key with `read:org_audit`?
**Back:** The primary owner, and no one else.

**Front:** Name three actions that need `write:members` and `write:rbac_groups` on the same key.
**Back:** Assigning the `managed` role during a role change, assigning the `managed` role on an invite, and assigning groups on an invite.

**Front:** Who owns the groups that `read:rbac_groups` and `write:rbac_groups` act on?
**Back:** The parent organization. A Claude Enterprise organization normally sits under a parent, which can hold several linked organizations, and those linked organizations share the parent's groups.

**Front:** A key lacks `read:org_audit` and holds `read:compliance_org_data`. What does it still need in order to see who made a Security posture attestation?
**Back:** `read:compliance_user_data`. Even with both scopes, the detail is visible only where the endpoint returns it for the organization.

**Front:** A key with `read:org_audit` reaches all linked organizations. Does it read the Compliance API and the Plugins API equally widely?
**Back:** Not necessarily. It reads the Compliance API of every linked organization, but the Plugins API only of linked organizations that have access to that API.